Multiagent orchestration is a Claude Managed Agents feature, in public beta as of May 6, 2026, in which one agent delegates to others. The delegating agent is called the lead agent. It breaks a job into pieces and hands each piece to a specialist agent. Every specialist has its own model, its own prompt, and its own tools.